**Briefing: how the campaign-plan skill measures earned and paid channels**

**Subject.** The Channel Selection Guide in the campaign-plan skill of Anthropic's marketing plugin assigns typical metrics to each channel.

**Earned channels.** PR/media, a high-effort channel for awareness, credibility and launches, is measured by coverage, share of voice (a brand's mentions versus competitors') and referral traffic. Guest content serves audience expansion, search engine optimization (SEO) and credibility at medium effort, and is tracked through referral traffic and backlinks. Influencer/partner work builds audience expansion and trust at medium-high effort, judged on reach, engagement and referral conversions. Community, rated medium, supports awareness, trust and feedback, with mentions, engagement and referral traffic as metrics. Reviews/ratings take low-medium effort, help credibility, SEO and consideration, and are read through review volume, rating and conversion lift.

**Paid channels.** Search ads use cost per click (CPC), click-through rate (CTR), conversion rate and cost per acquisition (CPA). Social ads have the longest list: cost per thousand impressions (CPM), CPC, CTR, CPA and return on ad spend (ROAS). Display/programmatic uses impressions, CPM and view-through conversions. Sponsored content is measured by engagement, leads and cost per lead. Events/sponsorships are measured by leads, meetings and pipeline influenced.

**Patterns.** Referral traffic is listed for three of the five earned channels: PR/media, guest content and community. None of the earned metrics is a cost figure, whereas four of the five paid channels include one, with events/sponsorships as the exception. Engagement is a metric shared across both groups, appearing for influencer/partner work, community and sponsored content.